Nothing was deleted, Anthropic said, for Free, Pro, and Max users whose selected model was Claude Haiku 4.5 on Oct 29, 2026, the day that model left Claude's model selector (the menu for choosing a model). Their selection changed instead. The changelog told them, "If Haiku 4.5 is your selected model, you're switched to Haiku 5.5," referring to Claude Haiku 5.5.